A path check that runs a single time, ahead of the moment the file is opened, cannot see a change made in between. Uploads in the browser toolset (`browser_toolset_20260801`) of the Anthropic Python SDK work this way: the policy approves the path, and the driver opens the file afterwards. Deny write access to the upload directories for everything within the model's reach. Those directories are the ones named in the `upload_roots` parameter of `BetaLocalFilePolicy`.